The termination-review skill in Anthropic's employment-legal plugin states its purpose in a few lines: "Most terminations are fine. A few are lawsuits waiting to happen." It runs the checklist meant to catch that second kind before the decision is final. The skill also says that it does not state the law. Jurisdiction-specific rules and release consideration periods are not stored in it; each one is researched and cited at the time of the individual review.